Connected tools such as Asana, Hubspot, Jira or Slack supply part of the information Claude draws on when it does a task in Claude Cowork, Anthropic's agentic AI system for knowledge work. The rest comes from the files and folders a user shares and from the prompt itself. Anthropic's term for all of this information together is context.